**Q: My understanding is that everything a Claude Managed Agents agent can use (custom tools, MCP connections, skills) gets dumped into one `tools` list. Have I got that right?**

Not quite. The agent object has three separate array fields for these, all top-level and all optional:

- `tools` holds the agent toolset, the MCP toolset and custom tools.
- `mcp_servers` holds the MCP server connections.
- `skills` holds skill references, up to a maximum of 500.

Your custom tools do belong in `tools`. MCP touches two fields: the server connection goes in `mcp_servers`, while the MCP toolset is an entry in `tools`. Skills have their own array.

You can omit any or all of the three, because only `name` and `model` are required when you create an agent with `POST /v1/agents`.